**What is `asyncio.shield` doing in the webhook handler? Can I just await the work directly?**

*Reviewing a teammate's Python handler for a Claude Managed Agents self-hosted worker, and the task wrapping looks like overkill.*

Keep it. The queued work runs in its own task, and the shield ensures that a dropped or timed-out webhook delivery doesn't cancel the work item:

```python
task = asyncio.create_task(run_queued_work())
inflight.add(task)
task.add_done_callback(inflight.discard)
try:
    await asyncio.shield(task)
except asyncio.CancelledError:
    return {"status": "shutting down"}, 503
return {"status": "ok"}, 200
```

`run_queued_work()` drains the queue, and `inflight` is a set of running tasks. In Anthropic's sample for this beta feature, only the handler's `shutdown()` function cancels those tasks. When `asyncio.CancelledError` reaches the handler, it responds 503 with `{"status": "shutting down"}`.